A contractor named Tomasz inherits a Terraform repository and needs to look up an outside identity provider that the client's Anthropic organization already trusts. He wonders how much he must fill in to get its details.

Only one value is needed. The `anthropic_federation_issuer` data source, part of the public-beta Anthropic Terraform provider (`anthropics/anthropic`), has a single required argument: `federation_issuer_id`, a String holding the ID of the federation issuer. A federation issuer is a registered external OIDC identity provider.

```hcl
data "anthropic_federation_issuer" "main" {
  federation_issuer_id = var.federation_issuer_id
}

output "issuer_name" {
  value = data.anthropic_federation_issuer.main.name
}
```

Every other attribute is read-only, including `id`, `name`, `issuer_url`, `jwks` and `poll_status`. Tomasz can read and output these values, but he cannot set them in the data block.